`/keyword-research` is a command provided by the Adspirer plugin, an ad management plugin in the Claude marketplace. Running it returns keyword suggestions accompanied by search volume, CPC (cost per click) ranges and budget guidance. In the example from Adspirer's listing, a description of a business and its city follows the command name:

```
/keyword-research emergency plumbing business in Chicago
```